# Questions and answers: log levels, roots and the handshake in stateless MCP

The answers describe SEP-2575 ("Make MCP Stateless"), a Final proposal for the Model Context Protocol (MCP) created 2025-06-18. It is a historical record of the accepted design, and the current MCP specification takes precedence.

**How does a client set the log level?**
It sets the level on each request, in the `_meta` field shown here. `logging/setLevel` is removed, and there is no replacement RPC to call.

```json
{
  "_meta": {
    "io.modelcontextprotocol/logLevel": "<level>"
  }
}
```

**How does a server learn the client's roots?**
It MUST use the `ListRootsRequest` mechanism of MRTR, described in SEP-2322. MRTR carries server-initiated requests within the scope of a specific client request. `roots/list` is removed as a top-level server-to-client RPC.

**Does the client still announce when roots change?**
No. `notifications/roots/list_changed` is removed, because the server fetches roots on demand via MRTR.

**What is the main decision behind the proposal?**
The mandatory initialization handshake is removed and stateless interaction becomes the default, under a "pay as you go" principle. Making the simplest model the default lowers implementation complexity for common use cases. It also lets any server instance handle any request, which brings straightforward horizontal scaling and better resilience.

**Could the handshake have stayed as an option?**
That alternative was considered and rejected. Servers and clients would each have needed two separate logic paths to build, test and maintain, which enlarges the surface area for bugs. An optional handshake would also violate the principle that a core function has one clear, obvious way to be performed.